A regional sales director has been handed plans for key customers that read like templates. Nothing in them shows whether the customer is using the product or paying attention. He asks whether a tool can produce planning documents based on what customers are really doing.

The Common Room plugin for Claude addresses that concern. It can build targeted prospect lists, generate weekly briefings for every upcoming call, and create strategic account plans. Its marketplace listing says these outputs are "all grounded in real signal data from product usage, engagement and intent signals, so every output reflects what's actually happening in your accounts."

For the director, the strategic account plan is the relevant output. By the listing's description, the plan would draw on those three kinds of signal: product usage, engagement, and intent. The same grounding is claimed for the prospect lists and the weekly briefings.